**Keeping the older model on as a reviewer**

A landscape design planner drafts planting layouts with Claude. The developer is moving the main work to Claude Sonnet 5.6 and likes the idea of keeping the familiar Claude Sonnet 5.5 around to give advice on tricky layouts. The mechanism is the advisor tool, a beta feature in which another model is named as the advisor.

This pairing doesn't work. The advisor tool accepts fewer advisors on Claude Sonnet 5.6, and a Claude Sonnet 5.6 request whose advisor is Claude Sonnet 5.5 returns a 400 error. The developer has to switch to a supported advisor, and Claude Sonnet 5.6 itself is one, so the planner can use the same model in both roles. If the switch changes the request's tools, it should be applied in new conversations, because the API checks the tools that precede any returned thinking block.